**Worked Example: Giving a Support Team One Connector Tool in Claude Enterprise**

An administrator on Claude's Enterprise plan wants the support team to use a single search tool on a ticketing connector, and none of that connector's other tools. An Owner has already added the connector under Organization settings > Connectors. The team's members are set to "Custom," so custom role permissions govern them.

**Create the role.** The create-role flow passes through the Connectors tab before saving, and there the administrator sees the default for a new role: "Needs approval" on every connector. Left alone, that default would not restrict the team to one tool.

**Narrow to the tool.** The administrator sets the ticketing connector to "Custom," sets the search tool to "Always allow," and leaves every other tool "Blocked." "Needs approval" would also have been a valid level for the one tool.

**Check the ceiling.** The organization-wide tool policy lists the search tool as "Needs approval." A role can grant the tool, but the stricter setting wins, so members see it capped at "Needs approval." For members to be able to set "Always allow," the organization-wide policy has to be raised to "Always allow" first. The policy also blocks the connector's delete tool, which makes that tool unavailable to everyone with no per-role block needed.

**Handle web search separately.** The team asks for web search as well, and the administrator doesn't find it on the Connectors tab. That tab governs only connectors that the organization has added. Built-in features such as web search and code execution are controlled on the role's Capabilities tab.